**A schema generator that puts `oneOf` at the top**

Marisol maintains a design-asset connector for Claude. Her schema generator expresses "either a folder or a project" as a `oneOf` at the very top of the upload tool's `inputSchema`. During testing, Claude's calls to that tool don't show up on her server.

For a tool that receives files through the experimental MCP extension `io.modelcontextprotocol/files`, four keywords must stay off the root of `inputSchema`: `x-mcp-file`, `allOf`, `anyOf`, and `oneOf`. If the root has any of them, calls of the tool might not reach the server. Other root keywords, such as `patternProperties`, can stop file transfers as well.

She should remove the root `oneOf` and check the folder-or-project rule in her own code. The `x-mcp-file` marker, which identifies the argument that takes a user's file, goes on that top-level argument's object schema. Transfers also require a Connectors Directory listing and MCP revision 2026-07-28.